**Q: I run Claude Code with Opus 4.6 through Amazon Bedrock. I thought auto mode wasn't offered for that model there, but my session started in it. What happened?**

That changed in Claude Code 2.1.328 (November 19, 2026). The release added auto mode, one of Claude Code's permission modes, for Claude Opus 4.6 and Sonnet 4.6 on Amazon Bedrock, Google Cloud's Agent Platform, Microsoft Foundry and Claude apps gateway. Interactive sessions with no permission mode start in it, which explains what you saw if you hadn't set one.

The same version changed plan mode and Bash prompts for those two models on third-party providers to use and offer auto mode, as on newer models. Setting `disableAutoMode` turns both of those off.